Rate limits on Claude Models on Google Cloud (Anthropic managed), the Anthropic-run Claude API reached through a Google Cloud project, are a topic for Anthropic Support. They sit in the same category as models and API errors, all of which concern Claude itself. Higher limits can be requested. If you are moving from an existing Anthropic organization or from Claude Models on Google Cloud (Google managed), check this offering's rate limits before you shift production traffic.